Scheduling posts, managing integrations, uploading media and tracking analytics are the four social media jobs named in one Claude marketplace listing. Someone who wants to schedule a post, upload the media for it, or follow its analytics from a command-line interface is the kind of user those jobs point to. The listing belongs to iHatePosting, a plugin that supplies an automation skill for the iHatePosting CLI.